HumanLayer, after its early progress landed it in Y Combinator's F24 batch, went all in on providing an API and SDK for human contact. The tools let AI agents reach people for feedback, input and approvals across Slack, email, SMS and other channels. Anthropic described this stage of the company in its November 2025 article on how three YC startups built with Claude Code.